**Q: I'm new to these reports, so let me check something. If Claude uses one person's connectors during a meeting, that counts as that person's usage and not as Claude Meetings usage. Have I got that right?**

Yes. The beta Analytics API reserves the `claude_meetings` product value for work that Claude Meetings runs for the organization rather than for a user account. Other Claude Meetings usage is reported as a member's own usage and does not appear under `claude_meetings`. Claude using a member's connectors in a meeting is an example of that other kind of usage. To find it, look at the member's own usage, because a `claude_meetings` filter will not return it.